`UserMessageParam::with()` takes no `role` in the Claude API PHP SDK for API version `2026-10-21`, which makes it one fix for an old positional call:

```php
UserMessageParam::with('Hello, Claude');
```

The other fix is to keep `MessageParam::with()` or `BetaMessageParam::with()` and swap `content` and `role`, because `role` is the first parameter now. Those two methods hand back the class that matches `role`. Calls written with named arguments work without edits.